**The `/archive` endpoint for vault credentials**

`POST /v1/vaults/{vault_id}/credentials/{credential_id}/archive` is the Archive a Credential endpoint in the beta Claude API for vaults. It extends the path of a single credential with an `/archive` suffix and uses the `POST` method. Archiving is a separate endpoint from deletion, which sends `DELETE` to the credential's own path with no suffix.

```
POST /v1/vaults/{vault_id}/credentials/{credential_id}/archive
DELETE /v1/vaults/{vault_id}/credentials/{credential_id}
```